Users of an online game-modding tool tend to type "fix the inventory" and then add details over six more messages: which bug, which files, what must stay unchanged. The tool runs on Claude Sonnet 5, and its developer notices that these long drip-fed sessions use many tokens.

On Claude Sonnet 5, vague or incomplete requests that get filled in gradually across several user turns tend to lower token efficiency, and sometimes performance too. The remedy is a clear, accurate first human turn that states the task, the intent behind it and the relevant constraints. That helps the model work with the most autonomy and intelligence while keeping extra token use after user turns low. The tool could collect those three items before sending anything, producing a first message like this:

```text
Task: fix item stacking in the inventory module.
Intent: players should stop losing items on pickup.
Constraints: keep the save-file format unchanged.
```